**The `status` field of a dream (Claude Dreams API, beta)**

The `status` field reports where a dream is in its lifecycle. A dream is an asynchronous job in the Claude API's Dreams API that reads a memory store and past sessions and writes a reorganized version of that memory store. Its `status` holds one of five values: `pending`, `running`, `completed`, `failed`, or `canceled`. The last three are final, so a dream that reaches one of them keeps that status. The Dreams API is in beta and requires `dreaming-2026-04-21` in the `anthropic-beta` header.